**`id` as the deduplication key for sessions and messages**

`id` is the field to deduplicate on when an integration repeatedly exports local sessions (Claude Enterprise sessions on users' machines) from the Compliance API. It serves at two levels: deduplicate the returned sessions on their `id`, then re-fetch transcripts and deduplicate the messages on theirs. A session's `created_at` is unsuitable as a key because it can shift between runs as older calls pass the retention period. Treat a session `id` as an opaque string, since its format might change without notice.